**Same error at home and at work**

Jonas uses Claude Code on a Pro plan for his hobby weather app and on a Team plan at his office. In one week he hit a spend limit in both, meaning his requests needed usage credits and those credits had reached their cap. The way to raise the limit depends on the plan.

On Pro, Max, and Ultra, he does it himself. He increases the monthly spend limit in **Settings > Usage** on claude.ai (https://claude.ai/settings/usage), or runs `/usage-credits`.

On Team and Enterprise, whoever manages billing increases the limit in **Organization settings > Usage** (https://claude.ai/admin-settings/usage). Jonas doesn't manage billing at work, so he asks an admin. Running `/usage-credits` in that session sends the request to his admin for him.

If the message names a reset time for a plan window, waiting also works.